**Q: What's actually wrong with declaring a method's params inline? It keeps everything in one place, which seems easier to maintain for a protocol like MCP.**

SEP-1319, the Model Context Protocol (MCP) proposal created on 2025-08-08, argued the opposite and listed hindered maintainability among its motivations. A data structure written inline inside one RPC method definition cannot be reused by other methods. The result is redundancy across the specification, and that makes future updates to the protocol more complex and more prone to errors. The proposal's remedy is to define parameter and result structures as standalone, named schemas, such as `CallToolRequestParams`, which RPC method definitions then reference. SEP-1319 has Final status.